A nonprofit food bank drafts thousands of donor thank-you letters and volunteer replies on a thin budget. It was content with Claude Sonnet 4.6 at `high` effort and would like to cut tokens after upgrading.

On Claude Sonnet 5, the `medium` level of the effort parameter is intended for cost-sensitive use cases that accept less intelligence in order to reduce token usage. As a rough mapping, Claude Sonnet 5 at `medium` is comparable in intelligence to Claude Sonnet 4.6 at `high`, so the letters have a reasonable starting point there.

The same developer later adds a harder job at `medium`: allocating perishable stock across pantries. If Claude Sonnet 5 under-thinks that workload, the first lever is raising effort. Prompting directly for more thinking comes second, for when finer control is needed.